**I've created a federation rule and a service account for keyless auth. How do I hand them to `ant apply` in GitHub Actions?**

Through four environment variables and one step. With Workload Identity Federation, the job authenticates to the Claude API using GitHub's OIDC token instead of a stored API key. The variables name the rule (`fdrl_...`), your organization, the service account (`svac_...`) and the file that holds the token. A step before the apply writes the token to that file, requesting the audience `https://api.anthropic.com`. The job also needs the `id-token: write` permission.

```yaml
env:
  ANTHROPIC_FEDERATION_RULE_ID: fdrl_...
  ANTHROPIC_ORGANIZATION_ID: 00000000-0000-0000-0000-000000000000
  ANTHROPIC_SERVICE_ACCOUNT_ID: svac_...
  ANTHROPIC_IDENTITY_TOKEN_FILE: /tmp/gha-jwt
steps:
  - name: Fetch GitHub OIDC token
    run: |
      curl -fsS -H "Authorization: Bearer $ACTIONS_ID_TOKEN_REQUEST_TOKEN" \
        "$ACTIONS_ID_TOKEN_REQUEST_URL&audience=https://api.anthropic.com" \
        | jq -r .value > "$ANTHROPIC_IDENTITY_TOKEN_FILE"
```